The team behind a travel-booking chatbot has been searching its code by hand for lines that alter conversation history, and nobody is sure what to search for. The bot uses the Claude API with Claude Haiku 5.5, a model with preserved thinking, where a replayed `thinking` block stays valid only if the system prompt, tools and messages before it are unchanged.

The `--scan` mode of the Python script `prefix_diff.py` already knows the common patterns:

```text
python3 shared/preserved-thinking-migration/prefix_diff.py --scan path/to/repo
```

It looks for timestamps and environment reads inside prompt builders, slicing of the messages array, tool lists mutated after session start, and an opening message rebuilt from state. It also flags tool results trimmed after the fact, reminder tags stripped with a regex, thinking blocks filtered out, round trips through the app's own message model, media caps and URL re-signing. Each hit is a regex lead that the team still has to read.